**Q: In the single-agent-loop-kit's upkeep step, does "shrink the system prompt" mean hunting down every rule that mentions a subagent we folded?**

No, that work should already be finished. When a subagent was folded, that is, turned into a skill and tools in the main agent, the rules and descriptions naming it were removed as part of that fold and scored along with it. Upkeep in Anthropic's single-agent-loop-kit deals with the leftovers that no single fold owned. There are three kinds: ordering rules between agents that no longer exist, rules that contradict each other, and lines that were written for an older model.